Amara is a student setting up her first project for sending webhook events into Claude Code. The install command lists a package called `zod`, yet the basic server file never imports it, and she wonders whether it is a mistake.

She is building a Claude Code channel, an MCP server that pushes events into a session. The example webhook project uses Bun and is created this way:

```bash
mkdir webhook-channel && cd webhook-channel
bun add @modelcontextprotocol/sdk zod
```

`zod` is there on purpose. The examples for permission relay, the option that forwards tool approval prompts to a remote channel, import `zod` directly, so it is installed together with the MCP SDK. The only package that a channel strictly requires is `@modelcontextprotocol/sdk`. Channels are in research preview; Team and Enterprise organizations must explicitly enable them.